**`text` and `thinking` blocks in a response**

The `text` block holds Claude's written answer in the `content` array of a Claude Messages API response. It isn't always the first block, since a `thinking` block can come ahead of it. Each block has a `type`, so code can select the answer by that field. With the Python `anthropic` SDK, where `message` is the result of `messages.create`, this line prints the text of the first block whose type is `text`:

```python
print(next(block.text for block in message.content if block.type == "text"))
```